Two years after a team sets up a nightly job that syncs members in its Claude Enterprise organization, the job's credential still has no expiration date coming. If the team wants a fresh secret, it makes a new key, moves the job over, checks that the job's requests work, and only then removes the earlier key. The credential that behaves this way, never expiring, is an Enterprise Admin API key.